**Q: I wrote a long design analysis for an MCP working group. Should I paste it into Discord?**

Put it in GitHub Discussions instead. Each Model Context Protocol (MCP) working group or interest group has a Discord channel, but that channel is for quick questions and coordination, and responses there are best effort.

Long-form technical discussion belongs in GitHub Discussions in the `modelcontextprotocol/modelcontextprotocol` repository, at https://github.com/modelcontextprotocol/modelcontextprotocol/discussions/. Those discussions are triaged weekly. A group may have its own Discussions category on request, so check whether yours has one. Leads are granted the roles needed to manage and moderate both the Discord channel and the discussions.